**`GOOGLE_APPLICATION_CREDENTIALS` under in-app Google sign-in**

`GOOGLE_APPLICATION_CREDENTIALS` is not set by Claude Desktop on 3P when users authenticate to Google Cloud's Agent Platform (formerly Vertex AI) through in-app Google sign-in, and the app writes no credentials file. Hooks and MCP servers that run on the device don't use this sign-in, and neither do commands in Code sessions. They use the user's own `gcloud` credentials, if there are any. Versions before 5.1231.0 differed in that they wrote the refresh token to a `.gcp-credentials.json` file in each session's folder.